**Q: Where do I set the thinking mode per model on self-hosted Managed Agents? Is there a token budget?**

Both live in the model's entry under `models.settings`, which a self-hosted Claude Managed Agents server reads from its YAML settings file only and keys by model ID.

The `thinking` field is the thinking mode that the server requests for the model. It takes one of two values, `enabled` or `adaptive`.

The `thinking_budget` field is a number of tokens, and the server sends it with `thinking: enabled`. It is the budget for that mode.

If the model is already in the server's built-in catalog and you leave either field out, the built-in value stays in place.